**Five mistaken assumptions about the Claude bash tool**

The bash tool (`bash_20250124`) is an Anthropic-provided tool that gives Claude a way to ask for shell commands. Newcomers can easily get the following points wrong.

**"Adding the tool means Claude executes commands."** It does not. This is a client tool. Claude states the command in a `tool_use` block, and the developer's application runs it in a persistent bash session and returns what it printed as a tool result.

**"Like any tool, it needs an `input_schema`."** The bash tool takes none. Its input fields, `command` and `restart`, are defined by a schema that is part of Claude's model and is closed to modification. The whole definition can be as short as this:

```json
{"type": "bash_20250124", "name": "bash"}
```

**"Returning stdout is enough."** The `tool_result` block, in which the application reports a command's output, should hold stderr as well as stdout.

**"It is limited to the Claude API."** The tool is stable there, and equally stable on Microsoft Foundry, on Claude Platform on AWS, on Amazon Bedrock including its bedrock-runtime variant, and on Claude Models on Google Cloud in both the Google managed and Anthropic managed forms.

**"Zero data retention applies without conditions."** The tool is eligible for zero data retention (ZDR), and it is run client-side in the developer's environment. The eligibility comes with a stated exception, which is that restrictions apply to Covered Models.